**`claude/code_review.severity`**

`claude/code_review.severity` gives a Claude Approvals rule the severity of the findings that Code Review has open on a pull request. Its value is one of `none`, `minimal`, or `high`. It comes from the prebuilt classifier `claude/code_review`, whose main answer is `pass` or `fail`, and it is written by adding `.severity` to that name. Claude Approvals is in public beta for organizations on Team and Enterprise plans.